**One Bedrock guardrail for all gateway traffic**

A cloud administrator named Tomás has already built an Amazon Bedrock guardrail for his company's internal tools. Developers reach Claude through the Claude apps gateway, and he wants their requests to pass through that same guardrail. His first idea is to try it on just one of his three Bedrock upstreams, the backends that the gateway sends requests through.

The gateway has a setting for the goal, but not for the partial trial. Claude Code 2.1.281 (September 23, 2026) added this key on Bedrock upstreams:

```
guardrail: {id, version}
```

It takes the guardrail's ID and version, and it applies that Amazon Bedrock guardrail to every request sent through those upstreams. The rule is all or nothing: the key must be set on all Bedrock upstreams or on none. Tomás therefore adds it to all three at once.